**Self-check: true or false on Claude Platform workspace administration**

A workspace is a subdivision of an organization with its own members, keys and resources. Decide on each statement before reading the answer.

**1. In the Python SDK, the member methods of the Admin API all take the workspace ID first.** False. Only `add` does, while `update` and `remove` lead with the user ID and take `workspace_id` by keyword:

```python
members = client.organization.workspaces.members

members.add("wrkspc_01JwQvzr7rXLA5AGx3HKfFUJ",
            user_id="user_01WxYzAbCdEfGhJkMnPqRsTu",
            workspace_role="workspace_developer")

members.update("user_01WxYzAbCdEfGhJkMnPqRsTu",
               workspace_id="wrkspc_01JwQvzr7rXLA5AGx3HKfFUJ",
               workspace_role="workspace_admin")

members.remove("user_01WxYzAbCdEfGhJkMnPqRsTu",
               workspace_id="wrkspc_01JwQvzr7rXLA5AGx3HKfFUJ")
```

Here `client` is `anthropic.Anthropic()` with Admin API credentials. The `add` and `update` results expose `user_id` and `workspace_role`.

**2. An archived workspace can be restored if it was archived by mistake.** False. `client.organization.workspaces.archive("wrkspc_01JwQvzr7rXLA5AGx3HKfFUJ")` is irreversible. It returns the workspace with `id` and `archived_at`, and the Developer API keys created for that workspace are all archived within seconds.

**3. A file uploaded with the Files API is available to requests in any workspace of the organization.** False. Files stay within their workspace, as do Message Batches from the Batch API and Skills from the Skills API.

**4. Prompt caches are separated by workspace.** True on the Claude API and on some cloud platforms.

**5. An API key is the credential for managing MCP tunnels.** False. Tunnels are managed with a `workspace:manage_tunnels` access token that comes from Workload Identity Federation.

**6. An organization developer can look at MCP tunnels in the Claude Console.** True, but only look. Managing them there is reserved for the admin organization role.